`inference_data_privacy.transcripts_storage` tells where copies of a Workspace's transcripts and its cases go, cases being Anthropic's safety findings about those transcripts. With type `external`, the copies are sent to the External Storage that `external_storage_id` names. With type `internal`, there is no External Storage, so no copies are made. A recent change may not have taken effect yet. The field appears in the `BetaWorkspace` response of the Claude API's beta Create Workspace endpoint when the feature is enabled and `efs-2026-10-01` is in the `anthropic-beta` header.

```json
{ "transcripts_storage": { "type": "internal" } }
```